**Q: What does discord-forum-post-design actually write? Just titles?**

More than titles. The `discord-forum-post-design` skill belongs to Discord Messages Skills by Automations.app, a plugin in the Claude marketplace, and it drafts four parts of a Discord forum post: the title, the first message, useful tags and follow-up questions. Its stated purpose is organized community discussions and support, so it applies both to a discussion topic you want to open and to a support post. As with the plugin's other instruction-only skills, the result is a draft, because the plugin has no account connection and does not send anything.